"The most rigid it'll ever be" is how Anthropic described its learning experience in August 2026, stating a belief that Claude would make highly personalized activities and exercises possible at a previously unreachable scale. At that time, learners were already prompted to practice with Claude while working through courses, tutorials, and use cases, with exercises built on reflecting and experimenting. The experience Anthropic was describing was Claude Academy.